**Building MCP allow and deny lists for Code sessions**

For a Claude Code `deniedMcpServers` list filled with their own entries, administrators of Claude Desktop on 3P use `deniedPluginMcpServers`, and it works with or without the allow key. For an `allowedMcpServers` list of their own entries, accompanied by `allowManagedMcpServersOnly` and by `strictPluginOnlyCustomization` at `["mcp"]`, they use `allowedPluginMcpServers`, which doesn't depend on `managedMcpServers` being configured. Code sessions get both as managed policy, ranking above user and project settings yet replaceable by a separate Claude Code policy.